**Decision Guide: Does the Page2AI Plugin Fit the Job?**

These questions help match a task to Page2AI, a plugin in the Claude marketplace. The answers follow what its listing states.

**Is the page public?**
Page2AI works from a public web page URL. Its job is to turn that page into clean Markdown, a plain-text format for structured documents, so that the result can serve as context, meaning reading material, for a large language model (LLM).

**Does the structure of the page matter?**
If the useful content sits under headings or inside tables, tab panels or code blocks, Page2AI keeps all four. Code blocks come through with language hints, the labels that say which programming language a block contains.

**Is the page's navigation needed?**
The plugin drops navigation during conversion. A task that depends on a page's navigation will not find it in the Markdown output.

**Is only part of the page relevant?**
In that case, pass a query along with the URL. Page2AI then returns only the sections that match the query and leaves out the rest of the page.

**Where does the fetching happen, and is there anything to install?**
Retrieval is handled by the hosted Page2AI server, located at page2ai.igorsaevets.com. Since that server fetches the pages, the user's computer has nothing installed on it.